**Python Agent SDK: `last_modified` on my sessions looks far too big for a Unix timestamp, and `file_size` came back `None`. Bug?**

No, both are expected. In `SDKSessionInfo`, the metadata type returned by `list_sessions()`, `last_modified` and `created_at` count milliseconds since epoch, so divide by 1000 if your code expects seconds. `last_modified` is an `int`, while `created_at` is `int | None` and needs a check first.

`file_size` is the size of the session file in bytes, and it is `None` for remote storage backends.

```python
from claude_agent_sdk import list_sessions

for session in list_sessions(limit=3):
    seconds = session.last_modified / 1000
    size = session.file_size  # bytes; None for remote storage backends
    print(session.session_id, seconds, size)
```